A session paused for approval in Claude Managed Agents (beta) stays paused indefinitely. Running a session unattended therefore requires a client that either answers the paused tool calls or interrupts the session. Sessions with async tools differ in one respect: while a call waits for approval, the agent's other work is not stopped.